Searching call recordings, opening transcripts and surfacing key insights can be done from Claude by users of one customer relationship management (CRM) integration, according to its entry in the Claude marketplace. The entry groups the three capabilities under the term "meeting intelligence". The integration in question is Attio, which connects Claude to a user's Attio CRM.